# A tour of the `anthropic_beta_workspace` schema

`anthropic_beta_workspace` belongs to the Anthropic Terraform provider, whose source address is `anthropics/anthropic`. It manages the same workspace as `anthropic_workspace` and adds `inference_data_privacy`. A workspace should be managed with one of the two types, not both. This tour stops at the two nested blocks and at the read-only attributes.

**First stop: `data_residency`.** All three arguments are optional. `allowed_inference_geos` is a List of String, while `default_inference_geo` and `workspace_geo` are Strings.

**Second stop: `inference_data_privacy`.** Its three members are optional as well: `human_review`, `safeguards_storage` and `transcripts_storage`. Inside `safeguards_storage` sits one of three nested attributes, `external`, `internal` or `none`. Using the block requires `efs-2026-10-01` in `betas`.

**Third stop: the read-only attributes.** There are four Strings. `id` gives the Workspace ID, and `compartment_id` identifies its encryption compartment. The two timestamps, `created_at` and `archived_at`, are RFC 3339 datetimes, and `archived_at` is `null` for a Workspace that is not archived.

```terraform
resource "anthropic_beta_workspace" "example_beta_workspace" {
  name  = "Workspace Name"
  betas = ["efs-2026-10-01"]
  data_residency = {
    default_inference_geo = "global"
  }
  inference_data_privacy = {
    safeguards_storage = {
      external = {
        external_storage_id = anthropic_beta_external_storage.example_beta_external_storage.id
      }
    }
  }
}

output "created_at" {
  value = anthropic_beta_workspace.example_beta_workspace.created_at
}
```

The `external` form shown here works only after Anthropic has enabled the organization for External Storage.